**Q: Quick check: `@zoom/videosdk-react` has seven custom hooks, all in one folder?**

Right. The `@zoom/videosdk-react` source, the official React SDK for Zoom Video SDK, keeps seven custom hooks in `src/hooks/`:

- `useSession` manages the complete lifecycle of a video session.
- `useSessionUsers` gives real-time access to all participants.
- `useMyself` returns the local user.
- `useVideoState` handles video capture state and controls.
- `useAudioState` handles audio state, including mute and capture.
- `useScreenshare` manages screen sharing.
- `useScreenShareUsers` returns the users currently sharing their screen.

The last two names differ in casing: `useScreenshare` has a lowercase "s" in "share", while `useScreenShareUsers` capitalizes it.